**Effort changes that don't persist in Claude Code**

An effort level chosen inside the Agent SDK, during a `-p` run, or in a session attached to a remote worker holds for that session and is not saved as the model's level. The same is true of some choices made interactively. To tell a saved change from a session-only one, read the output of the `/effort` command that made it, since Claude Code says there which of the two happened.